**Q: What is the journal-entry-prep skill in Anthropic's finance plugin for?**

It helps prepare journal entries for month-end close, with proper debits, credits and supporting documentation. The skill belongs to the Finance & Accounting plugin in Anthropic's GitHub repository anthropics/knowledge-work-plugins. Its description says to use it when booking accruals, prepaid amortization, fixed asset depreciation, payroll entries, revenue recognition or any manual journal entry. The header of its SKILL.md file gives the name and also marks the skill as not user-invocable:

```yaml
name: journal-entry-prep
user-invocable: false
```

The body of the skill covers best practices, standard entry types, documentation requirements and review workflows. It does not provide financial advice, and qualified financial professionals should review every entry before posting.